**`app.version`, `app.entrypoint` and the `vcs.*` attributes are opt-in**

`app.version` (the current Claude Code version) and `app.entrypoint` (how the session was launched) are Claude Code OpenTelemetry attributes that are off by default. `OTEL_METRICS_INCLUDE_VERSION` controls the first and `OTEL_METRICS_INCLUDE_ENTRYPOINT` controls the second. `vcs.repository.url.full`, `vcs.owner.name`, `vcs.repository.name` and `vcs.provider.name` identify the session's repository, are derived from its `origin` remote, and are also off by default. They need `OTEL_METRICS_INCLUDE_REPOSITORY` and Claude Code v2.1.269 or later.

```bash
export OTEL_METRICS_INCLUDE_VERSION=true
export OTEL_METRICS_INCLUDE_ENTRYPOINT=true
export OTEL_METRICS_INCLUDE_REPOSITORY=true
```